A checkmark on an alert could be read as the incident being resolved, when only the investigation has finished. For that reason the closing reaction is a flag, 🏁 `checkered_flag`, which replaces the opening 👀 on each relay deduped into the thread. A flapping close uses 🔁 `repeat`, and a verdict that still needs a person's action can take the slot too. Only one reaction sits on the alert, whether or not the investigation was requested. The scheme is part of claude-tag-oncall, the oncall plugin for @Claude Tag in Slack.